The "thinking blocks cannot be modified" error is a 400 `invalid_request_error` that a Claude API request can get when its thinking blocks don't match what the API returned. The message opens with the position of the offending block, for example `messages.1.content.0`, and contains this text:

```text
`thinking` or `redacted_thinking` blocks in the latest assistant message cannot be modified. These blocks must remain as they were in the original response.
```